**Camel case in Java, snake case in Rust: adding a Claude beta**

Adding the name of an experimental Claude API feature to a request is spelled `.add_beta()` in the Claude Rust SDK and `.addBeta()` in the Claude Java SDK. For a pair of features, Rust can pass one list:

```rust
.betas(["feature1", "feature2"])
```

Java repeats its method in a chain:

```java
.addBeta("feature1").addBeta("feature2")
```

What the two SDKs share is the entry point. Where Python uses `client.beta` without parentheses, Java and Rust reach the beta namespace by calling the method `client.beta()`.